**Our Claude traffic goes to a custom API base URL. I assume the self-hosted Managed Agents sandboxes are hardwired to Anthropic's endpoint and we'd need a separate build?**

No separate build is needed. The self-hosted sandboxes for Claude Managed Agents, meaning the dispatcher, sandbox image and Helm chart in the `sandboxes/` directory of anthropics/anthropic-cli, work against `https://api.anthropic.com` and equally against a custom API base URL.

Only one thing differs between the two setups: the base URL held in one Kubernetes Secret. A team on Anthropic's endpoint and a team on its own base URL therefore deploy the same dispatcher, the same sandbox image and the same chart, each with its own value in that Secret.